Priya works on a train with patchy reception, and her coding assistant sometimes goes quiet in the middle of an answer. After updating Claude Code, Anthropic's agentic coding tool for the terminal, she notices that the message shown during these pauses looks different and takes longer to appear. She wonders whether something is broken.

What she is seeing is a deliberate change to the stream-stall hint, the line Claude Code displays when a streaming response falls silent. Version 2.1.185 changed both its wording and its timing. Before that release, the hint read "No response from API · Retrying in …" and appeared after 10 seconds of silence. As of 2.1.185, it reads "Waiting for API response · will retry in …" and triggers after 20 seconds of silence. A 15-second gap that would once have raised the hint now passes without it.